Before each growth meeting, Noah, head of growth at a subscription coffee brand, exports email, paid and organic numbers and pastes them into slides by hand.

With HubSpot, Amplitude and Google Drive added as connectors, which give Claude access to those tools, he can make this a scheduled task in Claude. An example called Monday channel readout runs every Monday at 8:00 AM with this prompt:

```
Compare last week's email, paid, and organic numbers in HubSpot and Amplitude with the week before, using metric-definitions.md in the Marketing folder in Drive. Make slides for the growth meeting, label each number with the report it came from, and say what the data can't explain. Do not post or send anything.
```

Noah changes the folder and file names to ones Claude can open through his connectors. He checks the numbers against the reports before presenting them.